**My understanding is that in Claude's Vaults API only whole vaults can be archived, and a single credential can only be deleted. Did I get that right?**

That's mistaken, because individual credentials can be archived too. The Claude API's beta Vaults API gives credentials a delete operation and a separate archive operation. Deletion is a DELETE request on the credential's path, and archiving is a POST request to that path with `/archive` appended:

```
DELETE /v1/vaults/{vault_id}/credentials/{credential_id}
POST /v1/vaults/{vault_id}/credentials/{credential_id}/archive
```

Here `{vault_id}` names the vault and `{credential_id}` names the credential within it. Vaults have the same pair of operations, with `POST /v1/vaults/{vault_id}/archive` as the archive call for a whole vault.